A newsroom's research tool shows an assistant's work live, but the opening lines sometimes never appear. The Java code sends the editor's request first and only then starts listening.

That order causes the gap. A session in Claude Managed Agents (beta), which is a run of an agent, has a server-sent events (SSE) stream that only delivers events occurring after it opens. The fix is the stream-first pattern: open the stream, then send the user message.

```java
try (var stream = client.beta().sessions().events().streamStreaming(session.id())) {
    client.beta().sessions().events().send(session.id(), EventSendParams.builder()
        .addEvent(BetaManagedAgentsUserMessageEventParams.builder()
            .addTextContent("Summarize these interview notes")
            .build())
        .build());

    for (var event : stream) {
        if (event.isAgentMessage()) {
            event.asAgentMessage().content().forEach(block -> block.text().ifPresent(textBlock -> System.out.print(textBlock.text())));
        }
    }
}
```

Because `send` runs inside the `try` block, the stream is already open when the message goes out. Iterating the stream directly in a `for` loop needs Java SDK 3.3.0 or later.